The Text Editor Tool turns Claude into a code assistant. With it, Claude can read existing code and provide analysis, create new files and functions, modify code that is already there, set up test files, and refactor code across multiple files. The developer has to implement the file operations that Claude requests and supply the version matching the model: `text_editor_20250728` for Claude 4 and later, `text_editor_20250124` for earlier models.